**The keychain has the certificate, but Mac sessions still reject it**

Owen supports a design studio's Macs. The corporate certificate authority (CA) sits in the System keychain, yet in Claude Desktop on 3P (third-party inference) inference requests and remote MCP connections fail certificate verification.

Those connections come from the agent, the Claude Code engine that runs sessions. On macOS with Claude Desktop 4.16336.0 or later, Owen can hand the agent his private CA certificates as a PEM file. He sets `NODE_EXTRA_CA_CERTS` to the file's path in the `env` block of Claude Code managed settings, here `/Library/Application Support/ClaudeCode/managed-settings.json`:

```json
{
  "env": {
    "NODE_EXTRA_CA_CERTS": "/Library/Application Support/ClaudeCode/corp-ca.pem"
  },
  "parentSettingsBehavior": "merge"
}
```

`parentSettingsBehavior` belongs in a device's first managed settings, which could otherwise replace Claude Desktop's policy. After he quits and reopens Claude Desktop, the agent trusts those CAs in the Claude tab and in local Code sessions.